**Session counts for a plugin in Claude Code and Cowork**

Comparing a plugin's reach in Claude Code with its reach in Cowork calls for the number of distinct sessions in which it was invoked on each surface. The Claude API supplies both figures on the same row. A null in either place signals an aggregated row for which a distinct count could not be computed. In the Get Plugin Usage response (`/v1/organizations/analytics/plugins`), the Claude Code figure is `claude_code_metrics.distinct_session_plugin_used_count` and the Cowork figure is `cowork_metrics.distinct_session_plugin_used_count`.